On Monday the stock count for pallet wrap said 120. Today it says 12, and a warehouse supervisor is about to message all six people who share the inventory spreadsheet to ask who touched it.

He can look it up instead. The inventory lives in Claude Sheets, the spreadsheet built into Claude, which is in beta on Pro, Max, Ultra, Team, and Enterprise plans. Cell history there shows recent edits to a cell or its row, who made them, and when.

To open it, he right-clicks the cell with the suspicious count and selects "View history." With the editor's name and the time of the change, he can ask one person whether 12 was a typo. Because the view can cover the row as well, it also helps him check recent edits to the rest of that item's entry.